**Worked example: a long tool call, a failed send and a restart in Claude Managed Agents**

A team ships a coding assistant on Claude Managed Agents (beta) with the TypeScript SDK. Its custom tools, which run in the team's own client, include a test runner that can exceed 325 seconds and a ticket creator that needs approval. Real users rely on the client, and either trait alone points to the reference custom tool loop (`@anthropic-ai/sdk` 1.19.0 or later) as the base.

**Two calls arrive.** The session emits two `agent.custom_tool_use` events. The loop handles them side by side, so the ticket's approval prompt doesn't wait for the tests.

**A send fails.** The user approves the ticket, and the attempt to post the `user.tool_confirmation` returns a 500. The loop retries failed sends. Its client is configured like this:

```typescript
const sessions = client.withOptions({ maxRetries: 10 }).beta.sessions;
```

The loop's own send helper also waits 10 seconds and tries again after a retryable error. The allow eventually goes through.

**The process dies.** Both tools are running when the client crashes. On restart the loop recovers each call's state from the session's events. The allow from the earlier run stands as the decision for the ticket call.

**Both tools run again.** Any tool that was executing at the moment of the crash is executed once more. Rerunning tests does no harm here. The ticket creator could produce a duplicate, so the team wrote it to look for an existing ticket before creating one, which makes it safe to repeat.